An engineer building a math tutoring service wants Claude to think through each problem before answering, and she is trialling several Claude models from existing OpenAI SDK code. She wonders whether one setting works for all of them.

It depends on the model. Through the OpenAI SDK compatibility layer, which lets an OpenAI client call the Claude API, Claude 5 and later models and Claude Mythos Preview have thinking switched on by default. For those she leaves the `thinking` field out.

Any other model, such as Claude Sonnet 4.6, needs `thinking` set to `{"type": "enabled", "budget_tokens": N}`. The budget `N` has two bounds: 1,024 is the minimum, and it must stay below whichever of `max_tokens` or `max_completion_tokens` the request sets. Because the OpenAI SDK lacks a `thinking` parameter, the object travels as an extra request body field, which is `extra_body` in Python.